# Pre-merge checklist: `schemars` types in a Rust Claude project

Run through these items before merging code that hands Rust types to the Anthropic Rust SDK (beta) for tool use or for structured outputs.

**Dependencies**

- [ ] The `schemars` Cargo feature is enabled, since `parse()` needs it. One command that does so is `cargo add anthropic schemars serde --features anthropic/schemars,serde/derive`.

**Types**

- [ ] Each type carries `#[derive(serde::Deserialize, schemars::JsonSchema)]`.
- [ ] No tool has a hand-written JSON schema. `schemars` derives it from the type.
- [ ] Doc comments on tool inputs are accurate, because they feed into the derived schema too.

```rust
#[derive(serde::Deserialize, schemars::JsonSchema)]
struct GetWeather {
    /// The city to look up
    city: String,
}
```

**Tools (functions that Claude can call)**

- [ ] The input type is the type parameter of `Tool::for_type`, and the string argument is the tool's name.
- [ ] `.description()` says what the tool does.
- [ ] The tool reaches the request through `.add_tool(tool)` on `MessageCreateParams::builder()`.
- [ ] Each call's input is read with `parse_input()`, which returns the same type that defined the schema.

```rust
let tool = Tool::for_type::<GetWeather>("get_weather").description("Get the weather in a city");
```

**Structured outputs (replies as JSON matching a type)**

- [ ] The call is `parse::<T>()` on `client.messages()`, which has Claude answer in matching JSON and then deserializes it.
- [ ] The value is taken from `parsed_output` and unwrapped with `?`.

```rust
#[derive(serde::Deserialize, schemars::JsonSchema)]
struct Order {
    product: String,
    price: f64,
}

let reply = client.messages().parse::<Order>(params).await?;
let Order { product, price } = reply.parsed_output?;
```